**Support conversation: four questions about the Code tab in Claude Desktop**

**User:** Which Claude Code version is my session on?

**Support:** Open a local session in the Code tab and type `/status`. Find the **Claude Code** row. It holds a number like `2.1.286`.

**User:** A colleague has a session details panel, and I don't.

**Support:** Start a new session and look for the environment, the control for where Claude runs. Is it above the prompt box or under it?

**User:** Above.

**Support:** Then you have the earlier layout. It puts the environment and any project folder or repository above the prompt box, with the permission mode and model in the row below. It lacks the session details panel, and it also lacks saved local and SSH environments.

**User:** One project gives me `Failed to load session`.

**Support:** The folder you selected may be gone, file permissions may be blocking it, or its Git repository may need Git LFS that you haven't installed. Try picking another folder or restarting the app.

**User:** Yesterday I also got `Error 403: Forbidden`.

**Support:** For that error and other authentication failures, signing out and back in from the app menu is the fix that works most often. If it persists, verify that you have an active paid plan, meaning Pro, Max, Ultra, Team, or Enterprise, and check your internet connection and proxy settings.